# Worked example: retiring a shared Foundry API key in Claude for Microsoft 365

An organization deployed the Claude add-in for Excel, PowerPoint, Word and Outlook with Foundry direct and the resource API key. Its admin now wants keyless sign-in, in which each person authenticates with a Microsoft Entra ID token. The Entra app registration and the Cognitive Services User role assignments are already in place.

The admin removes `azure_api_key` from the manifest URL and sets these parameters, one shown per line:

```
azure_resource_name=<Foundry resource name>
entra_sso=1
graph_client_id=<application (client) ID of the Entra app registration>
entra_scope=https://cognitiveservices.azure.com/.default
gateway_auth_source=entra
```

The last line makes the add-in disregard any `azure_api_key` that it receives. That setting alone does not move existing users. A person who connected with the key before the change keeps that connection, and the add-in goes on sending the stored key until the person logs out.

The admin therefore follows a fixed order.

**First, deploy the updated manifest** and wait until it reaches the users who connected with the key.

**Second, ask those users to log out and sign in again.** Logging out deletes saved Claude for Outlook conversations and writing style, so the warning comes ahead of the request:

> Logging out of the Claude add-in deletes your saved Claude for Outlook conversations and writing style. When you are ready, log out, then sign in again with your Microsoft work account.

**Third, regenerate the key** in Azure Portal, under Keys and Endpoint, so that a stored copy of the old key no longer works.